To have Claude Code on Amazon Bedrock send Opus 4.7 requests to a profile named `opus-prod`, Opus 4.6 requests to `opus-46-prod`, and Sonnet 4.6 requests to `sonnet-prod`, write one pair per version: the Anthropic model ID on the left, the application inference profile ARN on the right. These pairs form an object in your settings file, stored under the `modelOverrides` key:

```json
{
  "modelOverrides": {
    "claude-opus-4-7": "arn:aws:bedrock:us-east-2:123456789012:application-inference-profile/opus-prod",
    "claude-opus-4-6": "arn:aws:bedrock:us-east-2:123456789012:application-inference-profile/opus-46-prod",
    "claude-sonnet-4-6": "arn:aws:bedrock:us-east-2:123456789012:application-inference-profile/sonnet-prod"
  }
}
```